**A script of mine has to start sessions against an agent managed by `ant apply`. Which key in the lockfile do I read?**

Open `claude-lock.json`, go to the `resources` object, find the entry keyed by the agent file's path, and read its `id`:

```json
"resources": {
  "./agents/summarizer.md": {
    "kind": "agent",
    "id": "agent_011CYm1BLqPXpQRk5khsSXrs",
    "version": "1",
    "hash": "d23251c8d99b3613a64f3f8d87f5fad4",
    "stamp": "1"
  }
}
```

In this example the key is `"./agents/summarizer.md"`, including the leading `./`, and the Claude API agent ID for starting a session is `agent_011CYm1BLqPXpQRk5khsSXrs`. The entry also carries `kind` (here `"agent"`), `version`, `hash` and `stamp`. The `hash` fingerprints what the command last sent. `ant apply` needs `ant` CLI version 1.30.0 or later, and its first run writes the lockfile to the directory that you run it from.